`file.id` is the identifier that the Python SDK returns after a Files API upload, and it is the value later used to mount that file in a Claude Managed Agents (beta) session. Uploading comes first in the workflow, before any mounting:

```python
file = client.files.upload(file=Path("data.csv"))
print(f"File ID: {file.id}")
```

On Amazon Bedrock, sessions get files without the Files API, so this upload step belongs to the Files API route.